Three authentication symptoms in Anthropic's CI security scanner have known meanings. A 401 followed by no entry in the Authentication events tab of the Claude Console usually points to a wrong rule ID. The reason `match_subject_prefix` points to a wrong subject pattern. Both concern the step "Get the Claude API token". For Foundry, `AADSTS70025` at `azure/login` indicates an application lacking a federated credential, and the subject sent appears in the log of that step. These diagnoses cover the Claude Security GitHub Action.